Dispatchers at a furniture-delivery company get daily van routes from an agent on the Claude API. The route lists are brief, and the spend comes from thinking and tool calls. The eval score is comfortably above the bar, so the developer is tempted to jump to a much cheaper model.

The recommended order starts elsewhere:

1. Lower the `effort` setting on the current model.
2. Check for a newer model in the same tier.
3. Only then drop a model tier, and sweep `effort` again there.

This path applies when thinking and tool calls dominate cost and the eval has headroom. It is always a direct capability trade, so each move is one notch followed by an eval run. The developer reads pass rate and cost per task together and reverts any step that saves money but gives back accuracy.